**I just cloned a repo whose `.claude/settings.json` has allow rules and a marketplace, but Claude Code seems to be ignoring them. Why?**

Check whether you have trusted that directory. Workspace trust is the approval you grant a directory through Claude Code's workspace trust dialog. Before you give it, Claude Code withholds some of the content that the repository supplies, and project allow rules and marketplaces from `.claude/settings.json` are two examples. Allow rules are permission rules that let a tool invocation go ahead, and a marketplace is a catalog of plugins. The hold lasts until you trust the directory.